# Worked example: one Python client for Azure VMs and Container Apps

A team runs the same Python worker on an Azure VM and on Container Apps, and authenticates to the Claude API with a managed identity through Workload Identity Federation. The worker must fetch a Microsoft Entra ID token from whichever local endpoint its platform exposes. `<APP_ID>` below is the client ID of the app registration that represents the Claude API audience.

```python
import os

import anthropic
import requests
from anthropic import WorkloadIdentityCredentials

AUDIENCE = "api://<APP_ID>"


def fetch_entra_token() -> str:
    if endpoint := os.environ.get("IDENTITY_ENDPOINT"):
        response = requests.get(
            endpoint,
            headers={"X-IDENTITY-HEADER": os.environ["IDENTITY_HEADER"]},
            params={"api-version": "2019-08-01", "resource": AUDIENCE},
            timeout=5,
        )
    else:
        response = requests.get(
            "http://169.254.169.254/metadata/identity/oauth2/token",
            headers={"Metadata": "true"},
            params={"api-version": "2018-02-01", "resource": AUDIENCE},
            timeout=5,
        )
    response.raise_for_status()
    return response.json()["access_token"]


client = anthropic.Anthropic(
    credentials=WorkloadIdentityCredentials(
        identity_token_provider=fetch_entra_token,
        federation_rule_id=os.environ["ANTHROPIC_FEDERATION_RULE_ID"],
        organization_id=os.environ["ANTHROPIC_ORGANIZATION_ID"],
        service_account_id=os.environ["ANTHROPIC_SERVICE_ACCOUNT_ID"],
        workspace_id=os.environ.get("ANTHROPIC_WORKSPACE_ID"),
    ),
)

message = client.messages.create(
    model="claude-opus-5-6",
    max_tokens=1024,
    messages=[{"role": "user", "content": "Hello from Azure"}],
)
print(next(block.text for block in message.content if block.type == "text"))
```

On Container Apps the first branch runs, as it would on App Service or Functions. It sends a GET to the URL in `IDENTITY_ENDPOINT`, copies `IDENTITY_HEADER` into the `X-IDENTITY-HEADER` header, and uses API version `2019-08-01`.

On the VM the second branch calls the Azure Instance Metadata Service (IMDS), which also serves VM Scale Sets, with `Metadata: true` and API version `2018-02-01`. If the resource later gains several user-assigned identities, the team adds `client_id=<IDENTITY_CLIENT_ID>` to the params to pick one. Both branches read the Entra token from `access_token` in the JSON body.

The function itself is passed to `identity_token_provider`, without being called. The Anthropic Python SDK exchanges the Entra token at `POST /v1/oauth/token`, uses the returned access token for `client.messages.create`, and invokes the function again for every refresh.